Input tokens and output tokens are limited separately when you call Claude through the Messages API. Each has its own per-minute cap, known as the input tokens per minute and output tokens per minute rate limits. The pair took the place of the single tokens per minute limit on November 20, 2024.